**Stop hook**

A stop hook in Claude Code can run your tests and refuse to end the turn when they fail. A hook is a check wired into Claude Code so that Claude can't skip it, and this one makes the tests a gate on the run. It is useful for unsupervised work, where the important questions are whether the tests passed and whether they were really run. A hook that exits with `exit 2` passes the failure back to Claude.